Called on a block param, `.cache_control(CacheControl::ephemeral())` places a prompt caching breakpoint on that one block of a Claude API request. In the Rust SDK (the `anthropic` crate, in beta), a system prompt is wrapped in `TextBlockParam::new(...)`, marked this way, and handed to the `system` setter inside an array.

```rust
use anthropic::types::messages::{CacheControl, TextBlockParam};

let system = TextBlockParam::new(long_system_prompt).cache_control(CacheControl::ephemeral());
let message = client.messages().create(params.system([system])).await?;
```